**"Make visuals look better." on Claude Opus 5.6**

This short prompt asks Claude Opus 5.6 for more polished visual work, and it belongs in the `user` message that requests the work:

```text
Make visuals look better.
```

It applies to tasks such as artifacts, webpages, and 3D scenes, where Claude Opus 5.6 keeps things simple unless asked for more. Adding it improved most visuals, with illustrations and graphics gaining the most. The cost was about 15–40 percent more output tokens and considerably longer requests.